Reviewing a project on his Mac, Idris notices that a command run by Claude Code could read a small folder named `app/g`, although he had opened up only `./app/[slug]` in the `allowRead` list.

Brackets play two roles in Claude Code's `sandbox.filesystem` path lists. They match the real directory name, and in every list on macOS, plus `denyRead` and `allowRead` on Linux and WSL2, they are a pattern as well. As a pattern, `./app/[slug]` matches any path under `app` whose name is a single character taken from `slug`, for instance `app/s` or `app/g`. When the entry sits in `allowRead`, or in `allowWrite` on macOS, sandboxed commands gain access to those extra paths. The remedy is to rename whichever ones the commands shouldn't reach, so Idris gives `app/g` a different name.